Before shipping a nightly job that pulls the organization's audit log, a developer at a language-exchange forum drafts a custom IAM statement for Claude Platform on AWS and copies in the production workspace ARN, as she does for inference roles.

That ARN would do nothing here. The log is the Compliance API's Activity Feed, read through `GET /v1/compliance/activities`, and its action `aws-external-anthropic:ListComplianceActivities` is account-scoped. A workspace ARN has no effect on it; the statement needs `Resource: "*"`.

She may not need the custom statement at all. Managed policies that carry the `List*` wildcard already include `ListComplianceActivities`, so a role with one of those attached has it. Either way, the route returns an error until the Compliance API is set up for the organization.